When a team pays for Claude month by month and wants to pay annually instead, its monthly subscription can be converted. This option applies to Claude Team plans with monthly subscriptions. The people who carry out the move from monthly to annual billing are those holding the Owner or Primary Owner role on that Team plan.